A legal operations manager is reviewing how his team's tools work. He opens the file for the skill that answers questions about investigation logs and is surprised to find only three instructions. He wants to know where the actual procedure is.

The file is the `investigation-query` skill in the employment-legal plugin (the Employment Counsel Plugin) of Anthropic's claude-for-legal repository. Its first instruction explains the brevity: Claude is told to load the `internal-investigation` reference skill and run its Mode 3 (Query). The detailed log-query process, the citation rules and the gap-flagging templates all live in that reference skill, and Claude is to load it before doing substantive work.

To see how a query is carried out, the manager reads `internal-investigation`. The `investigation-query` file gives him the command, `/employment-legal:investigation-query`, the instructions and example questions.